**Sonnet and Haiku versions with advisor support on Anthropic-managed Google Cloud**

Two Haiku versions (Claude Haiku 4.5 and Claude Haiku 5.5) and four Sonnet versions (Claude Sonnet 4.6, Claude Sonnet 5, Claude Sonnet 5.5 and Claude Sonnet 5.6) appear in the supported list for Messages API requests on Claude Models on Google Cloud (Anthropic managed). That list belongs to the advisor tool, a beta feature in which the executor model handling a task receives a plan or course correction from a separate advisor model.